The platform team at a car-sharing company is writing an internal cheat sheet, since engineers keep copying Python argument names into other languages when connecting to Claude Platform on AWS. The beta client takes an API key, an AWS access key with its secret, or a named AWS profile, and each SDK spells these its own way:

| SDK | API key | Access key | Secret key | Profile |
| --- | --- | --- | --- | --- |
| Python | `api_key` | `aws_access_key` | `aws_secret_key` | `aws_profile` |
| TypeScript, PHP | `apiKey` | `awsAccessKey` | `awsSecretAccessKey` | `awsProfile` |
| Go | `APIKey` | `AWSAccessKey` | `AWSSecretAccessKey` | `AWSProfile` |
| Java | `.apiKey()` | `.awsAccessKey()` | `.awsSecretAccessKey()` | `.awsProfile()` |
| C# (`AwsClientOptions`) | `.ApiKey` | `.AwsAccessKey` | `.AwsSecretAccessKey` | `.AwsProfile` |
| Rust | `Auth::ApiKey` | `Auth::provider()` | `aws_credential_types::Credentials` | `Auth::Profile` |

Ruby differs from Python on the secret key, which it calls `aws_secret_access_key` in place of `aws_secret_key`. An API key is sent as an `Authorization: Bearer` header, while the other options sign requests with AWS SigV4.